A declined request on Claude Opus 5.6 shows up in the response itself. Its safety classifiers can turn down a Messages API call, and the returned message then reports `"refusal"` as its `stop_reason`. Python code detects that case with one comparison:

```python
response = client.messages.create(...)

if response.stop_reason == "refusal":
    # Handle refusal appropriately
    pass
```

To learn which kind of refusal occurred, read the category from `stop_details.category`, written `StopDetails.Category` in C# and Go and `stopDetails.category` in Java and PHP.